**How isolated are tasks in Claude Code cloud sessions? Do my tasks share one long-lived server?**

They don't share one. Each task in a Claude Code cloud session runs in complete isolation, on a virtual machine that exists only for that particular task. Starting another task means another isolated environment, even when both work on the same GitHub repository. The virtual machine also carries security controls, including restricted network access and protected credential handling. If a task needs the network, to install packages for example, you can configure the level of internet access its environment has.